**Claude.ai and Claude Code for API integration work: a comparison**

Anthropic's article "How to integrate APIs seamlessly" (October 27, 2025) describes two ways to work with Claude on an integration.

| | Claude.ai | Claude Code |
|---|---|---|
| What it is | A free web interface | An agentic terminal tool in the development environment |
| Access | Any browser, desktop or mobile device | The terminal, launched in the project |
| Typical input | Pasted API specifications and questions about authentication flows | The entire codebase, which it analyzes |
| Recommended for | Evaluating new APIs, understanding authentication requirements, planning error handling, researching vendor behavior by web search | Boilerplate client code, complex authentication across multiple files, comprehensive test suites |

Claude.ai belongs to the stage before any code exists. The article recommends asking which scenarios trigger timeouts, rate limiting or authentication failures, with a prompt such as "What could break with this payment API during high traffic? Include rate limiting and timeout scenarios." It says Claude then outlines common culprits, among them token expiration windows, connection pooling limits and idempotency requirements. Idempotency means that repeating a request has the same effect as sending it once.

Claude Code takes over when the work covers several services or when error handling must reach across the codebase. There, the article says, it reads the API specification, produces typed clients with error handling and authentication flows in the project's existing style, and builds retries from the project's own utilities. The article calls the terminal integration essential for implementations that touch configuration files, environment variables and CI/CD pipelines.